On Friday, Hugo's database-migration plugin for Claude Code loaded fine. On Monday he opened a terminal, ran `claude --plugin-dir ./my-plugin`, and got an error reporting that the plugin it depends on is not installed, even though the folder is still on his disk.

The cause is the missing flag. On Friday he had loaded the dependency from a local folder with its own `--plugin-dir`, and he never installed it from its marketplace. Until he does, Claude Code stops loading his plugin in any session where the local copy is absent, and it reports the dependency as not installed.

Hugo has two fixes. He can start the session with both flags again:

```bash
claude --plugin-dir ./my-dependency --plugin-dir ./my-plugin
```

Or he can install the dependency from its marketplace, after which that flag is no longer needed for it.